# Checklist: monitoring Access Transparency logs for several organizations

A parent organization may want one job that watches the transparency logs of its enrolled child organizations. A parent-organization Compliance Access Key can read each child's log through the Compliance API by naming the child on every request. The log is in beta, so expect that endpoints and response shapes can change.

**Keep one record per organization.** Logs are not shared: every organization has its own, identified by an origin string that is fixed for the organization's lifetime. Take each UUID from the Organization page in the Claude Console and build the origin yourself, as in this Python helper:

```python
def log_origin(organization_uuid: str) -> str:
    return f"axt.anthropic.com/{organization_uuid}"
```

Since the origin never changes, it works as a stable key for that organization's saved state.

**Allow for logs that do not exist yet.** Enabling Access Transparency does not create the log. The first Access Transparency event recorded for the organization after enablement does. An organization with no such event gets `404` from every transparency log endpoint, so report it as "no log yet" instead of as a failed verification.

**Refresh verification keys.** Checkpoints are the signed statements that commit to a log's contents, and the verifier keys endpoint returns the public keys that sign them. During a planned rotation, Anthropic lists the new key ahead of using it and leaves earlier keys in place, so stored checkpoints continue to verify.

**Label the output modestly.** The log is informational. Anthropic has not designed or certified it to meet any security, privacy, or regulatory requirement, and judging its fit with your obligations is your responsibility.